# Which field does a finding belong in? A guide to the asset-comps schemas

The asset-comps skill in the anthropics/life-sciences repository lists competitors in `enumeration.json` (Phase 1) and stores research in `findings.json` (Phase 2). "Subject asset" means the drug whose competitors are mapped.

**A development stage.** If it is in the subject asset's indication, it goes in the competitor's `stage` in `enumeration.json`, with `stage_region` and `stage_source_url`. The choices are Preclinical, Phase I, Phase II, Phase III, Under review, Marketed, Withdrawn and Discontinued. A higher stage in another indication or region goes in `other_stages`.

**A trial result on a primary endpoint.** Add an `efficacy` entry in `findings.json` with the endpoint, population and line of therapy, comparator, specific numbers (with confidence interval if available), NCT number or trial name, and `head_to_head`.

**An adverse event rate.** Put it in `key_aes` within `safety`, which also records the trial or label, population, comparator and `black_box`.

**Other details of a competitor.** Dose and route go in `dosing_route`. Practical barriers and unserved patient populations go in `limitations`. Line of therapy and typical patient go in `positioning`. Publicly reported sales or market share of a marketed drug go in `commercial`. Being ahead of, level with or behind the subject asset goes in `timeline`, and the comparison with it in `differentiation_vs_subject`.

**A claim about the landscape.** Use `landscape`, with `topic` set to `soc_outcomes`, `unmet_need`, `combinations` or `failure_reason`.

**The citation.** Supply `source_url`, `source_type` and a verbatim `quote`. An entry in `other_sources` names its field in `supports`. For a licensed record, follow the `licensed` exception in `00-research-standards.md` instead of giving `source_url` and `quote`.